**Q: The policy prompt that ships with scan-plugins looks really thin. Am I supposed to replace it?**

The action's README advises it. The bundled `policy/prompt.md` in anthropics/claude-plugins-community's scan-plugins action is intentionally minimal: it cites the public Software Directory Policy and Acceptable Use Policy and asks for a pass/fail verdict, without enumerating specific detection heuristics. Organizations running the action should maintain a more detailed prompt in a private location, so detection logic and regression fixtures aren't published alongside the deployed scanner, and pass it through the `policy-prompt` input. That prompt should come from a trusted ref, not from the change under review.

```yaml
      - uses: anthropics/claude-plugins-community/.github/actions/scan-plugins@<PINNED-SHA>
        with:
          anthropic-api-key: ${{ secrets.ANTHROPIC_API_KEY }}
          policy-prompt: .github/policy/prompt.md   # repo-local, synced from private source
```